**Q: My cloud session never shows up when I type `@` in Claude Code. Is @-mentioning local only?**

Not strictly, but local sessions are what you see at first. The `@` typeahead (Claude Code v2.1.232 or later), which you use to name the target of a cross-session message, lists your other live sessions on this machine. A session beyond this machine, meaning a cloud session or a Remote Control session, joins the list only after Claude has listed or messaged your sessions beyond this machine. The fix is to ask Claude to list those sessions first. After that, type `@` with the opening letters of the name and the remote session can appear in the typeahead.